**`OTEL_LOG_TOOL_DETAILS` and `tool_decision` events**

`OTEL_LOG_TOOL_DETAILS=1` is the Claude Code environment setting that added `tool_parameters` to `tool_decision` telemetry events, starting with version 2.1.157 on May 29, 2026. The `tool_parameters` data carried details such as bash commands and the names of MCP tools or skills. Its inclusion depended on the variable being set to `1`:

```bash
export OTEL_LOG_TOOL_DETAILS=1
```